**Sessions that authenticate without an API key in the TypeScript Agent SDK**

Logging in through claude.ai, presenting a bearer token and going through a cloud provider are all examples of authentication that involves no API key. With no key, Claude Code has no key origin to name, so `ANTHROPIC_API_KEY`, `apiKeyHelper` and `/login managed key` don't apply. Code reading the init message (`SDKSystemMessage`) in the TypeScript Agent SDK sees such a session marked by an `apiKeySource` of `none`.